**`target_amount` vs `threshold_amount` on `prepaid_auto_recharge_updated`: which is which? I assumed both were whole currency amounts.**

They aren't whole currency amounts. In the Claude Compliance API, both numbers on a `prepaid_auto_recharge_updated` activity are expressed in minor units, so convert them before you display them as ordinary prices.

As for the difference, `threshold_amount` is the amount that triggers a recharge, and `target_amount` is the target recharge amount. The activity itself comes from `GET /v1/compliance/activities` and means that auto-recharge settings were updated for an API prepaid organization.

Either field may be missing or null, because both are typed `optional number or null`. Check for a value before doing arithmetic on it.